On a factory's maintenance project, an engineer tries to let the Claude Managed Agents assistant answer technicians while machine diagnostics run. The option that a colleague described is missing from the `ant` CLI on her laptop and from the SDK in the project. The tool calls themselves are served by `EnvironmentWorker`, installed months ago.

The option is async tools, set with the `async_tools` field when a session is created. An older SDK or `ant` CLI version doesn't have that field, so both need the latest version.

Updating the code that creates sessions isn't enough here. If `EnvironmentWorker` or the session tool runner serves the calls, it must be updated before async tools are used. Her order of work is to update `EnvironmentWorker`, the SDK and the CLI first, and only then create sessions with `async_tools={"type": "enabled"}` on a model that supports the feature.